An administrator at an accounting software firm gets a request from a product marketer, Hana, who wants to read usage numbers for the firm's Claude directory connector and fix a sentence in its description. The administrator starts hunting for a separate "view metrics" permission.

The Claude directory submissions dashboard, in the developer portal at claude.ai/directory/manage, uses the same access as submitting to the directory. The plan and role requirements that decide who can submit a connector also decide who can use the dashboard. That access covers viewing submissions, metrics, and reviewer feedback, and it also covers editing and submitting listings. The administrator's job is to check whether Hana meets those submission requirements, keeping in mind that the access that lets her read numbers also lets her edit and submit listings.